Owen's data engineering team keeps its review guidance in a skill, `.claude/skills/api-review/SKILL.md`, which the root `REVIEW.md` includes. He added two sentences to the skill, one to skip the notebooks folder and one to limit minor comments. Reviews still comment on notebooks.

The instructions are in the wrong file. Code Review doesn't accept an included skill's text as the reason for excluding findings or for capping Nits. Both kinds of instruction belong in `REVIEW.md` itself or in a file beside it at the repository root. Owen moves them:

```markdown
# Review instructions

Report at most five Nits per review.
Don't report findings under `notebooks/`.

@.claude/skills/api-review/SKILL.md
```

He could instead put them in a root file such as `review-exclusions.md` and include it with the line `@review-exclusions.md`. Either way, he merges the change into his protected default branch.